**The feed configuration block in the regulatory-legal plugin**

Anthropic's claude-for-legal repository on GitHub includes a plugin for regulatory counsel called regulatory-legal. Its setup skill, `/regulatory-legal:cold-start-interview`, interviews the user and then adds a block headed "Feed configuration" to the plugin's config. The block is a template, with bracketed fields filled from the interview:

```markdown
## Feed configuration

**Free feeds (always active):**
| Regulator | Source | URL/method |
|---|---|---|
| [name] | Federal Register API / RSS / manual | [endpoint or "manual entry"] |

**Paid feeds (if configured):**
| Service | Subscription | Alerts |
|---|---|---|
| [Paid feed provider] | [yes/no] | [alert names] |
| CourtListener | [yes/no] | [tracker names] |

**Manual entry:** Enabled — paste any regulatory development to trigger diff + gap tracking.

**Comment tracking:** [Enabled / Disabled]
**Default comment decision owner:** [name]
**Check cadence:** [daily / weekly]
```

The two tables carry different conditions. Free feeds are labelled "always active", and each regulator gets its own row saying how it is followed (Federal Register API, RSS or manual) and giving either an endpoint or the words "manual entry". Paid feeds appear only if configured. That table has one row for a paid feed provider, which lists alert names, and one for CourtListener, which lists tracker names, each with a yes or no under Subscription.

Manual entry is the one setting below the tables that the template fills in ahead of time. It reads Enabled, which means that a user can paste in any regulatory development and set off a diff against internal policies along with gap tracking.

Three fields remain. Comment tracking is either Enabled or Disabled, the default comment decision owner is a name, and the check cadence is daily or weekly.